On `bedrock-mantle`, the endpoint that serves Claude in Amazon Bedrock, the Global endpoint type routes each request dynamically across all available AWS regions. Its goal is maximum availability, and it adds no pricing premium. The second endpoint type, Regional, behaves differently: it resolves to the single AWS region that you specify, and it exists for data-residency requirements. Regional usage is priced 10 percent above Global usage.